Seven experiments were tried on a log-triage bot for an operations team, three were kept, and the lead who must approve the merge cannot tell which three or why. The bot sorts server alerts through the Claude API, and the experiments came from `/claude-api hillclimb`, which changes the codebase round by round and reruns a fixed eval.

The closing report lists the changes actually applied to the codebase at that moment. Each comes with its one-sentence "why", taken from the `change.md` written for that round. Specificity matters because the report is what lets someone trust the diff enough to merge it. A line like "reworded the system prompt" is not enough. For this bot, a usable reason reads more like "told the model to group repeated alerts, because duplicates were being escalated separately."